Which value applies when an environment variable and a loaded profile disagree about the same setting on Claude Platform? The Anthropic SDK keeps what the profile, a named configuration file, states explicitly, and it uses environment variables only for fields that were left out. Take the workspace for a Workload Identity Federation token as an example. The export below takes effect only when the active profile has no `workspace_id` of its own, because the explicit field outranks `ANTHROPIC_WORKSPACE_ID`.

```bash
export ANTHROPIC_WORKSPACE_ID="wrkspc_..."
```